Clear roles, a written north star (the team's stated goal), the right information access and trust are not unique to work with AI. Claude Academy's course "Building Effective Human-Agent Teams" notes that all four also support teams that have no agents. What changes when AI agents join the team is how much these practices matter: adding agents makes each of them even more important.